Mid-conversation `role: "system"` messages are accepted only by some Claude models. A model that the Mid-conversation system messages page does not list, such as Claude Sonnet 5, does not accept them. The same limit covers `tool_addition`, `tool_removal` and `clear_at`, which come with these messages. A harness on the Claude API that routes one conversation to several models needs to check each target model against that list.